A Safety Case is a case that Anthropic's automated safety monitoring has found and flagged. Moving to Enterprise Frontier Safeguards (EFS), the beta Zero Data Retention offering for eligible organizations on Claude's most capable models, does not switch that monitoring off, and Anthropic continues to run it. The change is in who looks at the results. Under EFS, each Safety Case is reviewed by people at the customer's organization, and reviewers at Anthropic don't do that review.